**When a task budget or clock adds little**

A task budget (one token allowance shared across an agent loop) and a clock (elapsed time shown to the model) are signals, meaning counts the model can see and pace itself to. They contribute little when tasks are short and take few calls, since there is little to pace. The agent in the Claude Cookbook's Latency Optimization guide (November 2, 2026), tested on Opus 5.5, Sonnet 5.5 and Haiku 5.5, skipped both. It kept a timeout, a turn cap, `max_tokens` and a last-call message.